Dana's coding tool keeps one source file, `file:///project/src/main.rs`, in the model's context through a Model Context Protocol (MCP) server. Her workaround for stale content is to re-read that file every few seconds, even though it rarely changes.

Resource subscriptions in MCP specification 2026-07-28 replace that loop. The client sends a `subscriptions/listen` request and puts the URIs it wants to watch in `notifications.resourceSubscriptions`. The request opens a stream, and whenever a watched resource changes, the server delivers `notifications/resources/updated` on that stream.

Support is optional for servers. The `subscribe` feature of the `resources` capability indicates whether a server offers these resource-specific update notifications, so Dana should check that her server advertises it. She then lists the `main.rs` URI in `resourceSubscriptions` and waits for the update message.